**`relaunchEnforcementHours`: availability and default**

`relaunchEnforcementHours` saw two changes besides its new JSON path in Claude Desktop v1.46388.1 (2026-09-04). First, it became settable from device management, so its availability covered both MDM and served configuration (a bootstrap URL). Second, the default that applies when no configuration tier sets the key rose from 1 hour to 24 hours. In the nested served format, that release read the value from `lifecycle.relaunchEnforcementHours`.